**Q: We run Claude in fast mode on Microsoft Foundry. What should I list as the fallback when a request is refused? Can I use the non-fast deployment of the same model?**

Pick a different model. On Microsoft Foundry, fast mode comes with its own model IDs, so the deployment you name matters. Each fallback should meet two conditions: it is a deployment of a model other than the one that refused, and it is one without `-fast`. The non-fast deployment of the same model fails the first condition.

This guidance applies to client-side fallback, where SDK middleware resends the refused request, and to a retry that you implement in your own code.